**Shape of a `usage.iterations` entry**

`usage.iterations` holds one entry per attempt when server-side fallback (beta, Claude Messages API) reruns a refused request. Every entry reports its own `model`, `input_tokens`, `output_tokens`, `cache_read_input_tokens` and `cache_creation_input_tokens`. A declined attempt from a sample response looks like this:

```json
{
  "type": "message",
  "model": "claude-opus-5-5",
  "input_tokens": 535,
  "output_tokens": 0,
  "cache_read_input_tokens": 0,
  "cache_creation_input_tokens": 0
}
```

The top-level counts in that sample, 412 input and 264 output tokens, equal those of the `fallback_message` entry that follows it.